**SHORT proof tail (math-proof siege skill)**

The SHORT tail is the reduced closing sequence of `/math-proof:siege`, used when the ledger script's gate output begins `CONCLUDE`. It consists of a draft, a commit wave and finalize, with no refine step and no select step. Because no select judge runs, the orchestrating session builds DIR/r3_verify.md itself by shell concatenation and writes no r3_q files. DIR is the run directory, and r3_verify.md is the query asking a worker to check the draft proof. The commit wave contains that one file alone.